A localization specialist has human-written versions of several passages and wants a number showing how closely machine-written text resembles them. Looking through the summarization evaluation in Anthropic's claude-cookbooks repository, she finds the script for that job: `bleu_eval.py`.

The script implements the BLEU score. BLEU stands for Bilingual Evaluation Understudy, and the score measures the similarity between machine-generated text and reference texts. Since the measure is a comparison, reference texts like her human-written versions form one side of it. `bleu_eval.py` is one of three custom evaluations in the suite, which runs on the Promptfoo evaluation tool, and those custom evaluations need extra Python dependencies installed first in order to run properly:

```
pip install nltk rouge-score
```